Online stores need backend functions such as inventory, order management and secure payments, and Hostinger handles them with its own internally built e-commerce engine. The company integrated Anthropic's Claude, which generates the website code, with that engine. The result, by the claim of Anthropic's case study, was the first AI-powered coding tool to include integrated online store functionality: Hostinger Horizons.